**Storing a default effort level for the current model**

A default effort level can be saved per model in the user settings file, where it lives under `modelSettings`. From TypeScript Agent SDK v0.3.277 (which bundles Claude Code v2.1.277), a running query can write that default for its current model. One value is an exception: `max` exists only for a session, so sending it leaves the file untouched. The session that makes the call keeps the effort level it already has. The way to save the default is the `Query` method `updateSettings()` with the `"userSettings"` source and the `effortLevel` key.